AWS credentials can read the Activity Feed and call the Safety Cases API (beta) on Claude Platform on AWS, after a setup step has been completed. Someone who has the Admin role and is also allowed the `UpdateComplianceSettings` IAM action opens the Claude Console and switches the feature on. The feature being enabled in that step is the Compliance API.